Most questions sent to a bike-repair shop's chat assistant are easy: opening hours, the price of a tube. Once in a while a customer describes a strange grinding noise with three possible causes. The owner wants the monthly bill down and replies quicker, and the developer's first idea is to stop Claude from reasoning altogether.

On Claude Platform, lowering effort is the better choice for faster or cheaper responses. Effort is the setting with levels such as `low` and `high`. At lower effort Claude can still think about the rare hard request, so the grinding-noise customer can get a reasoned answer. Turning off thinking through `thinking.type` on the Messages API removes that up-front reasoning and lowers quality on tasks with several steps.

The developer drops effort to `low` and measures. Turning thinking off becomes worth considering only if a short task is still too slow there.